**If I follow my district's AI policy to the letter, have I covered responsible use?**

Not entirely, according to Claude Academy's AI Fluency for K-12 Educators course. It teaches that responsible AI use goes beyond following rules, because you will meet gray areas where policy gives no clear answer. Those cases call for your pedagogical and ethical judgment. One question the course raises is when relying on AI might replace thinking that students need to do themselves, and you have to weigh that in your own context. Rules still matter: data protections like FERPA apply to AI tools, and student information belongs only in district-approved ones. For the unclear cases, the course's ethics lesson has you name your main concerns and turn them into commitments you can keep.